**When a null workspace no longer means "default"**

A lookup table mapping a missing workspace to the label "Default" made sense with Claude's legacy Usage and Cost API, which had no ID for that workspace in its results. After a move to the beta Usage and Cost Analytics API, default-workspace usage arrives under its actual ID, so the table needs that ID. Claude Enterprise integrations on an Analytics API key see something else: they get no workspace or key value at all, because `workspace_id` and `api_key_id` are both `null`.